**We have a telemetry destination set to cover all workspaces, so surely it shows up for any workspace ID I filter by? I got an empty list.**

That assumption has one exception. In the `workspace_ids[]` filter of the Claude API's beta List Telemetry Destinations endpoint (`GET /v1/organizations/telemetry_destinations`), an ID that isn't the ID of one of your organization's workspaces matches no destination at all. Even a destination whose `workspaces.type` is `all` isn't matched by such an ID.

Since an `all` destination does cover every workspace that belongs to the organization, start by checking the `wrkspc_...` value you sent. A mistyped ID, or one from a different organization, would produce the empty result you saw.